**How can I tell how many tokens my call to Claude used? And is there any way to find out beforehand, so I'm not surprised?**

The Claude API covers both cases. After a call, read the `usage` field: every response includes it, and it reports what the request consumed. Before a call, use the token counting API, which estimates a request's tokens ahead of sending it.

The two tools suit different moments. If you are about to attach a long document and want to know whether it fits in the model's context window (the text the model can reference while responding), get an estimate from the token counting API. To track what a running conversation has actually consumed, check `usage` on each response.